**`tool_result` is omitted from a resuming request**

A `tool_result` block normally answers a `tool_use` block, the tool call that Claude writes. Resumable Messages (beta, Claude API) makes an exception for paused turns. If a paused response's `content` includes a complete `tool_use` block, that block goes back in the `assistant` message of the resuming request with no `tool_result` attached, alongside the resumption token. A response whose `stop_reason` is `tool_use` is a different case: it has no `resumption` field, so nothing is left to resume.